**Setup of our plugin pipeline stalled on a bad scan. Which fallback comes first?** *I'm setting up a release pipeline with the Claude Plugins API, and the content scan blocks the version I want served. My instinct is a fresh upload.*

A fresh upload is the last choice, and members can lose a plugin that isn't pinned yet after an upload. Take the first case that fits:

1. Another stored version has the content you want: repeat the scan check for that version.
2. The plugin is unpinned and the scan doesn't withhold its served version: complete setup with the served version, then upload the new version as a build.
3. Otherwise, upload a new version and check its scan. If the result is the same and you have nothing more to change, contact support.

The version you move to becomes the one you want served.